Suppose that setting up Enterprise Frontier Safeguards (EFS) on Claude Platform produces a new user profile, while your application already has one that was approved to cover all of it. The right choice is to stay with the profile that holds the approval. The whole-application path calls for one user profile approved for the entire application, and your existing profile already meets that need.